**Q: I'm new to working with GEO. When the nextflow-development skill starts on a study, what does it find out, and what will I see?**

In the GEO/SRA workflow of the nextflow-development skill (part of Anthropic's bio-research plugin), the opening stage queries NCBI/SRA, retrieves the study's metadata, detects the organism and identifies the data type. You are then shown a summary listing the organism, genome, data type, pipeline, number of samples and download size. The workflow's illustration, using GSE309891 as the example request, shows Human, GRCh38, RNA-Seq, the rnaseq pipeline, 12 samples (6 treated, 6 control) and about 24 GB. You confirm the genome and pipeline after reading it.